Logs from a translation agency's subtitle-processing agent contain a puzzling line:

```
Error: Tool 'wait' not found
```

Nobody on the team wrote a function called `wait`. They had been experimenting with letting Claude continue during long jobs, while keeping their existing SDK tool runner setup.

The message is the tool runner's error for an unknown tool. The runner, a beta helper in the Claude Platform SDKs that executes tool calls automatically, doesn't support async tools, the Messages API feature that lets Claude keep working while a slow tool runs. That feature has a wait tool, and when a call to it reaches the runner, the runner replies with this error.

The agency has two options. It can stay with the runner, where Claude waits for every tool's result, or it can write the loop itself in order to use async tools.